**Worked example: readying a Rust project to manage EFS customer-owned storage**

A developer is writing a Rust tool that registers a Google Cloud Storage bucket as customer-owned storage, the Enterprise Frontier Safeguards (EFS, beta) feature that stores Sealed Safety Data in the customer's cloud account. The tool uses the Admin API through the Anthropic Rust SDK.

Her first step is to enable the SDK's Admin API methods, which the `admin` feature turns on:

```bash
cargo add anthropic --features admin
```

Next comes the credential. She confirms that her account has the admin role, obtains an access token scoped `org:admin`, and prepares her shell:

```bash
export ANTHROPIC_AUTH_TOKEN="<org:admin access token>"
unset ANTHROPIC_API_KEY
```

That pair of commands is the same for the `ant` CLI and for the Python, TypeScript, C#, Go, Java, PHP and Ruby SDKs. Every request in the storage setup needs this token.

For calls on the External Storage, Anthropic's record of the bucket, she writes no header code. The Rust SDK attaches the credential, `anthropic-version`, and `anthropic-beta: efs-2026-10-01` by itself.

Error handling is where her Rust code departs from a teammate's Go version. In Go, as in Python, TypeScript, C#, Java, PHP and Ruby, a refused request produces an error whose text includes the complete response body, and the teammate reads `error.details.error_code` from it. The Rust error's text doesn't hold the body, so she calls `error_code()` on the API error instead.